The Cube MCP server lets Claude extend a customer's financial model in Cube by creating formulas, dimensions and tags. Its tools include `create_formula`, `create_dimension` and `create_tag`. The Cube Software listing in the Claude marketplace describes the capability as "Extend your model," which means Claude can add to the model as well as read from it.